**Q: In the single-agent-loop-kit support-desk example run, what did the audit decide about `orders` and `shipping`, and why was returns changed first?**

The audit's verdict for the `orders` and `shipping` subagents was a merge. The plan's worklist carries out that merge as one fold of the pair straight into the main agent, and the plan's default order places it ahead of the returns fold.

The 2026-10-08 run started with returns anyway because the runbook in `anthropics/single-agent-loop-kit` asks for returns first, on the grounds that it is the smallest change to watch. Since that run made only the one change, the fold of `orders` and `shipping` was not run in it.